**We call Claude through more than one platform. Does the beta header for reading a memory change between the direct API, AWS, and Google Cloud?**

It stays the same. Anthropic's examples for Retrieve a Memory, the beta endpoint that fetches one memory from a memory store, send an identical pair of headers on the Claude API, on Claude Platform on AWS, and on Google Cloud (Anthropic managed):

```
anthropic-version: 2026-10-21
anthropic-beta: agent-memory-2026-07-22
```

The differences between platforms are in the URL, the credentials, and the workspace ID. The Claude API example uses a bearer API key, AWS uses SigV4 signing plus an `anthropic-workspace-id` header, and Google Cloud uses a gcloud access token with the project and workspace in the URL.